**I expected Claude's stream in Java to be a plain sequence of strings. Why does sample code need two `flatMap` calls just to print words?**

The stream carries events, not strings. With the Messages API in the Anthropic Java SDK, `streamResponse.stream()` yields objects of type `RawMessageStreamEvent`, and each `flatMap` narrows them by one level:

```java
try (StreamResponse<RawMessageStreamEvent> streamResponse = client.messages().createStreaming(params)) {
    streamResponse.stream()
        .flatMap(event -> event.contentBlockDelta().stream())
        .flatMap(deltaEvent -> deltaEvent.delta().text().stream())
        .forEach(textDelta -> System.out.print(textDelta.text()));
}
```

The first step, `event.contentBlockDelta().stream()`, keeps the content block delta events, which are the incremental pieces of content. The second, `deltaEvent.delta().text().stream()`, keeps the deltas that are text. Calling `text()` on each of those gives you the text to print.